**Searching and bulk-updating records with Claude**

Routine data tasks, namely searching, filtering and aggregating records and creating or updating them in bulk, can be handed to Claude when it has access to a workspace in the app builder Softr. Claude then acts on the user's data directly. Softr's Claude marketplace listing describes this as the day-to-day use of the Softr connector.